A freelance developer builds Claude API integrations for two clients, a garden-supply store and a tutoring agency. She is about to upload files for the garden store with the `ant` command-line tool and cannot remember which client she last signed in for.

One command answers the question:

```bash
ant auth status
```

It confirms which organization and which workspace the CLI is logged in to. It also warns when an environment variable is overriding the login from `ant auth login`.

The check is useful before `curl` calls as well. The command `ant auth print-credentials --access-token` prints the token of the active profile, so she runs `ant auth status` first and then sends the token in the `Authorization` header as a bearer token.